**`path_prefix` when listing memories**

`path_prefix` scopes a memory listing to one directory of a Claude Managed Agents memory store, the beta feature whose text documents (memories) persist across sessions and are addressed by path. The value must end with `/`, and it matches whole path segments. With `path_prefix=/notes/`, the list includes `/notes/todo.md` but not `/notes-archive/todo.md`. In the Python SDK:

```python
page = client.beta.memory_stores.memories.list(
    store.id,
    path_prefix="/notes/",
)
```